**If I put `inferenceCredentialHelper` directly in our MDM profile, will Claude Desktop users have to approve it?**

No. Claude Desktop asks for consent only for values that arrive in a bootstrap response, meaning the JSON returned by a configuration server you host. The same keys delivered through device management apply without prompting. The **Apply settings from your organization?** dialog depends on how a value is delivered, so `inferenceCredentialHelper` in a managed profile doesn't raise it.

One caution applies if you also run a bootstrap server. When a bootstrap response is available, it is the effective configuration, and the app doesn't consult MDM for any key that the server is permitted to set. A key like that, omitted from the response, is treated as unset.